Over half a billion is the count Anthropic gave on June 25, 2025 for the creations its users had produced since the feature launched, and it attributed them to millions of users. Educational games and productivity tools marked the span of what had been built. The feature being counted was artifacts, which users create by telling Claude an idea.